The `/comps` command in Anthropic's anthropics/financial-services repository assigns two additional metrics each to Manufacturing and Healthcare companies in a comparable company analysis. Manufacturing gets Asset Turnover and CapEx/Revenue, the ratio of capital expenditure to revenue. Healthcare gets R&D/Revenue, the ratio of research and development spending to revenue, along with Pipeline Value. Both entries appear in the command's table of industry-specific metrics.